**I figured Google Cloud logs every use of a KMS key automatically. Will I see Anthropic's use of my key in Cloud Logging without changing anything?**

Not with the default settings. Cloud Logging records Anthropic's use of your key through Cloud KMS Data Access audit logs, and those are off by default. Turning them on is a prerequisite for setting up customer-managed encryption keys (CMEK) for Claude with Google Cloud KMS.

Enable both types, Data Read and Data Write, before you start. Google explains how to configure them at `https://docs.cloud.google.com/logging/docs/audit/configure-data-access`. The prerequisite holds for Claude Platform, Claude Enterprise, and Claude Models on Google Cloud (Anthropic managed).